**The architecture of the Daily brief quickstart**

The Daily brief quickstart, found at `managed-agents/daily-brief` in the anthropics/claude-quickstarts GitHub repository, builds an agent that reads Slack channels and GitHub pull requests and posts one short brief to Slack. It is a scheduled deployment on Claude Managed Agents rather than an app, so nothing in the project runs as a long-lived process. Working with it requires version 2.0 or later of the `ant` command-line tool, plus `jq`.

In place of a server, the project has six resource files in `agents/daily-brief/`, and the command `ant apply` reconciles them. They define one agent, one environment, two memory stores, one vault for credentials and one deployment.

These pieces come together at run time. The cron schedule in `deployment.md` starts a fresh session for every run, and that session works through the run steps written in `agent.md` with a budget of $5 per run. What carries over between runs lives in the two memory stores. The first is read-only and holds `/mnt/memory/preferences/preferences.md`. The second, mounted at `/mnt/memory/state/`, can be read and written, and it keeps the bookmarks, ledger, notes and run records.

Two different routes connect the session to outside services, and both draw on the same vault. For Slack, the agent uses `curl` to call `conversations.history` and `chat.postMessage`, authenticating with an environment variable, `$SLACK_BOT_TOKEN`, that is substituted by the vault and restricted to slack.com. For GitHub, the agent goes through the GitHub MCP server, which it reaches with a read-only token stored as a `static_bearer` credential.